After hearing that reasoning summaries come late on Claude Sonnet 5.6, the maker of a choir arrangement tool plans to drop streaming and show each finished reply in one piece. Her assumption is that the whole response is held back.

The delay is narrower than that. On Claude Sonnet 5.6 and Claude Opus 5.6, it applies to the thinking summary, the condensed account of reasoning that a `thinking` block holds when `display` is `"summarized"`. That summary arrives once the block's reasoning ends. The rest of the Claude API response streams as usual, so the harmony suggestions in the `text` block can still appear on screen as they arrive.

Progress updates stream normally too. A thinking block holds either reasoning or one progress update, and the wait concerns the summaries of reasoning. She can keep streaming and design only the summary area around the pause.